**What counts toward the `MEMORY.md` limits**

The read limits on Claude Code's auto memory index `MEMORY.md` (200 lines or 25KB) apply only to content that actually loads. YAML frontmatter and block-level HTML comments are stripped out before loading, so they add nothing to the measurement. Versions before v2.1.211 measured the raw file instead, which meant frontmatter or comments could set off the over-limit error even though the loaded content was within bounds.